**Need to mock the server's call so I can unit-test my token callback. Request and response shapes for self-hosted Claude Managed Agents `oauth_exchange`?**

The server sends the assertion callback a `POST` with a JSON body like this:

```json
{
  "version": 1,
  "purpose": "inference",
  "session": {
    "id": "sesn_011CZkZAtmR3yMPDzynEDxu7",
    "agent_id": "agent_011CYm1BLqPXpQRk5khsSXrs",
    "environment_id": "env_01595EKxaaTTGwwY3kyXdtbs"
  },
  "principal": {
    "issuer": "https://login.example.com/oauth2/default",
    "subject": "00u1a2b3c4d5e6f7g8h9"
  },
  "request_id": "req_011CSHoEeqs5C35K2UUqR7Fy"
}
```

`principal` identifies the caller that created the session. Your callback answers with status `200` and a body holding the assertion, a signed statement that is usually a JWT:

```json
{ "assertion": "<signed JWT>", "reuse": "session" }
```

Add one test with an extra, unrecognized field in the request. The callback should ignore fields that it doesn't know, so that test should still get a `200`.